Elation Health launched its clinical AI platform in August 2025, and Anthropic's customer story reports that overall adoption of AI tools across the platform had more than tripled among active clinicians since then. Within that portfolio, the Claude-powered Clinical Insights chart summary feature emerged as the fastest-adopted AI feature. Its usage doubled after the migration to Claude, and weekly prescriber usage was steadily trending upwards.